**In the Claude API's beta organization endpoints, the permissions for an RBAC Role have their own path nested under the role, correct?**

Correct. The endpoint is named List RBAC Role Permissions, and it lists the permissions that an RBAC Role grants. Its path is the path of a single role with `/permissions` appended:

```
GET /v1/organizations/rbac_roles/{rbac_role_id}/permissions
```

The method is GET, and `{rbac_role_id}` stands for the ID of the role whose permissions you want. Drop the trailing `/permissions` and you have a different beta endpoint, Get RBAC Role, which retrieves the RBAC Role itself by ID.